Elena's veterinary-records company is keeping its Claude integration quiet until a launch announcement. There is no documentation site yet, and she worries that submitting the MCP connector (the server that exposes the company's tools to Claude) to Anthropic's directory means either building one first or revealing the launch early.

Neither is necessary. A directory submission does need public documentation, but the deadline is the connector's publish date. The format can be modest, since a blog post or help-center article is sufficient. During review, the docs can be shared privately with Anthropic.

Elena drafts one help-center article about the connector and shares it privately with Anthropic while the submission is under review. She makes the article public by the date the connector is published, which meets the requirement.